Code that parses Claude Managed Agents responses can rely on one field in per-tool overrides that request code may skip. In the `configs` array of the agent toolset, `name` identifies the built-in tool, and the server derives a second field of equal value from it. That field is `type`, present in every response. The `web_search` and `web_fetch` entries differ from the others in also taking web settings. A request entry without `type` looks like this:

```json
{ "name": "edit", "permission_policy": { "type": "always_ask" } }
```